Several teams share one workspace at a sports-statistics site, and its default processing region may be changed by someone else. The developer of the match-recap assistant wants her assistant's choice fixed in its own configuration rather than inherited.

For an agent in Claude Managed Agents (beta), that setting is `inference_geo`, placed next to `id` in the object form of `model`. It accepts two values, `"us"` and `"global"`, and setting it pins the agent's inference geo:

```json
{"id": "claude-opus-5-6", "inference_geo": "global"}
```

With the field unset, each model request follows whatever the workspace's default inference geo is at the time that request is served. A change to the default would then affect her later requests.

Not every model supports the setting. Putting `inference_geo` on a model that doesn't support it returns a 400 error.